**`sandboxes` versus `sandboxclaims` in the `cma` namespace**

`sandboxes` and `sandboxclaims` are the Kubernetes resources that give you the sandbox name for a self-hosted Claude Managed Agents session. Both are filtered with the `anthropic.com/session-id` label. GKE reads the name from `sandboxes`:

```bash
kubectl -n cma get sandboxes \
  -l anthropic.com/session-id=sesn_local_011CZkZAtmR3yMPDzynEDxu7 \
  -o jsonpath='{.items[*].metadata.name}'
```

Other Kubernetes clusters read it from the status of `sandboxclaims`:

```bash
kubectl -n cma get sandboxclaims \
  -l anthropic.com/session-id=sesn_local_011CZkZAtmR3yMPDzynEDxu7 \
  -o jsonpath='{.items[*].status.sandbox.name}'
```

Replace the example ID with your session's ID.